A contractor named Oksana wrote a parser that treats the list of federation rules as a bare JSON array. It breaks on the first real response, and she needs to know what shape to model in her client code.

The Claude API's List Federation Rules endpoint, `GET /v1/organizations/federation_rules` in the beta organization API, returns an object with two members. `data` is an array of `BetaFederationRule` objects, one for each rule on the page. `next_page` is either a string, the opaque cursor for the next page, or null when there are no more results. With each rule cut down to three fields, a final page looks like this:

```json
{
  "data": [
    {
      "id": "fdrl_01SDCCSbTxrXDpWc1phhtcfK",
      "name": "prod-deploy-pipeline",
      "type": "federation_rule"
    }
  ],
  "next_page": null
}
```

Oksana should iterate over `data` and declare `next_page` as nullable. Calls require an `org:admin` OAuth access token; Admin API keys are not accepted.